CRC (Challenge-Response Check) validation is a request that Zoom sends when a webhook URL is added or changed, according to the Zoom plugin's webhook server example in Anthropic's knowledge-work-plugins repository. The server must respond within 3 seconds. The request is a POST whose JSON body carries the event name `endpoint.url_validation`, a `plainToken` inside `payload`, and an `event_ts` timestamp:

```json
{
  "event": "endpoint.url_validation",
  "payload": {
    "plainToken": "qgg8vlvZRS6UYooatFL8Aw"
  },
  "event_ts": 1654503849680
}
```